**`list_cost` is a rounded figure**

The `list_cost` field, found on a Claude Managed Agents (beta) session and in its events, reports spend at public list rates as whole cents, rounded to the nearest cent. Budget enforcement does not use this rounded number; it checks the exact, unrounded list cost. The reported value can consequently read as much as half a cent higher or lower than the amount that decides whether the session pauses.